**Q: Am I right that variables like `BASH_ENV` and `NODE_OPTIONS`, which Claude Code's sec-default mod pins, don't affect every process Claude Code spawns?**

You are. The sec-default mod stops user-installed plugins from writing ten variables that can load code into child processes, and its README says each of them reaches some children, not all. `BASH_ENV` reaches a bash that is not interactive. `ENV` reaches an interactive shell running in sh mode. `NODE_OPTIONS` reaches a Node child. For the loader variables whose names begin with `DYLD_`, the README notes that macOS drops them for protected binaries.